**Does Claude Haiku 5.5 have its own tokenizer, or does it share one with other Claude models?**

It shares one. Claude Haiku 5.5 uses the same newer tokenizer as Claude 4.7 and later models. A tokenizer is the component that splits text into tokens, the units in which the Claude API measures prompt size and output length.

The model it differs from is its predecessor, Claude Haiku 4.5. Identical input text comes out to approximately 30 percent more tokens on Claude Haiku 5.5 than on Claude Haiku 4.5, which is the pattern for every model on the newer tokenizer. Token counts you recorded on Haiku 4.5 therefore need measuring again, while the format of your API requests and responses isn't touched by the tokenizer.